Moving the pull request review crew from claude-quickstarts (`pr-review-crew/`) onto Claude Managed Agents takes two changes on top of the ordinary setup. First, install `ripgrep`, because the search tools in that runtime depend on it. Second, select the runtime by giving the variable `CREW_RUNTIME` the value `managed`, written as `CREW_RUNTIME=managed`.